Picture an employee who wants their company to pay for the Claude usage inside a vendor's product. The company's Claude organization has to be one that pays Anthropic directly, or it isn't eligible. The employee can approve the vendor's app only if they are an Admin or have the Billing role in that organization, since other roles can't give approval. These are the customer requirements of Linked billing, part of the Claude Platform OAuth beta.